**Can a nightly job hit the Claude Code Analytics API with a service account key?**

Yes, provided that the key is scoped to the organization. Such a key carries the permissions of its service account. The Claude Code Analytics API belongs to the Admin API and needs Admin API credentials, which can be any of these:

1. A Console Admin API key.
2. An access token that has the `org:admin` scope.
3. A personal key scoped to the organization, acting with the permissions of its user.
4. A service account key scoped to the organization, acting with the permissions of its service account.

Scope is what rules a key out. Any key limited to a single workspace won't work for this API, and that includes workspace keys.